Vault credential matching for Model Context Protocol (MCP) servers in Claude Managed Agents (beta) compares a credential's `mcp_server_url` with the `url` the agent declares. Against a declared `https://mcp.example.com/api`, the outcomes are:

| Credential URL | Difference | Match |
| --- | --- | --- |
| `https://MCP.example.com/api` | host casing | yes |
| `https://mcp.example.com:443/api` | default port | yes |
| `https://mcp.example.com/api/` | trailing slash | yes |
| `https://mcp.example.com/v2` | path | no |
| `https://eu.mcp.example.com/api` | subdomain | no |
| `https://mcp.example.com:8443/api` | non-default port | no |